Claude can back a claim with one sentence from your document or with a whole paragraph, and both come from the same mechanism. A longer cited passage is several consecutive sentences chained together, each of them a unit that the Claude API marked out before Claude answered. That preparatory step runs on documents submitted with citations enabled and fixes the smallest span a citation can cover. It is called chunking.